**Is it safe to clear a whole group of sessions in `claude agents`?**

*I want to tidy up, but I'm nervous about wiping work I haven't committed.*

Removing sessions can lose uncommitted changes and git-ignored files, and Claude Code 2.1.359 (January 5, 2027) made that visible in advance. With that release, pressing ctrl+x on a section in `claude agents` began telling you which sessions would lose uncommitted changes or git-ignored files. The removal happens when you press ctrl+x again, so read the message between the two presses and save anything you need.

Version 2.1.359 also changed the confirmation for removing a session in `claude agents`: it began saying when that session's conversation is kept.